**Q: I've seen MCP-UI, then OpenAI's Apps SDK, and now something called MCP Apps. Is this an unrelated third attempt at the same thing?**

MCP Apps grew directly out of the other two. It is an extension to the Model Context Protocol that lets servers deliver interactive user interfaces to hosts, and SEP-1865 (created 2025-11-21) designed it to unify the approaches pioneered by MCP-UI and the Apps SDK into a single, open standard. MCP-UI is a community project for MCP apps built on UI resources; OpenAI's Apps SDK lets developers build interactive applications inside ChatGPT with MCP as its backbone. The proposal stated that the architecture of both significantly informed the design of MCP Apps.